Keeping personal accounts out of work tools is the purpose of one option Claude admins can turn to: requiring that an MCP connector only ever connects through the organization's identity provider (IdP). The option belongs to enterprise-managed authorization, which Anthropic announced in beta on June 18, 2026, with Okta as the first identity provider.